Computing a fleet-wide metric like p95 latency, analyzing a transcript, or simulating a proposed change can all be done from a chat thread on Vapi, the enterprise platform for AI voice agents. A chat thread can also be used to provision a new phone number or to run a web search that fills gaps in a prompt. These tasks are carried out by Composer, Vapi's assistant powered by Claude.